To check whether a moderation pipeline reaches the intended decisions, one can feed it samples that already carry an expected label and compare the output against that label. This is how Anthropic's cookbook "Content policy enforcement with Claude" is evaluated. The labeled samples live in `data/<domain>/samples.jsonl`, one file per domain, and the evaluation sends all three domains through the complete pipeline. The cookbook sits under `capabilities/content_moderation` in the anthropics/claude-cookbooks repository on GitHub.